**How patient is the example async tool loop? The numbers**

With async tools on the Claude Messages API, a slow tool call is first answered with `status: "running"` and completed later, so quitting the agent loop at the wrong moment throws away work in progress. Anthropic's example Python loop tolerates some interruptions and gives up on others.

| Event | Tolerance |
| --- | --- |
| A request fails | Up to 10 retries by the client; the SDK default is 2 |
| Claude ends its turn while a call runs | Up to 30 minutes for a running call to finish |
| Claude ends its turn with no call running | None: the loop ends |
| The response stops for another reason, such as `max_tokens` | None: the loop ends |

The higher retry count exists for brief API overloads, which would otherwise end the loop while a call is still running. The 10 retries usually take under a minute, or longer when the API says how long to wait.

The 30-minute wait exists because `end_turn` doesn't mean the work is done. If a call finishes inside that time, the loop sends the late results (the follow-up `tool_result` blocks) and carries on. If none does, it ends.

The `max_tokens` row has one more consequence: that response is discarded and never enters `messages`.

Every one of these exits passes through the same `finally` block, as does an error during a wait. There the program saves final results that it hadn't sent into `messages`, shuts down the work behind calls that are still running, and marks each of those calls as ended with a `failed` result.